A price target is easier to defend when the assumptions behind it are visible and its response to different scenarios is known. After drafting an investment memo in Claude, an analyst can request both in a follow-up prompt. One example asks Claude to walk through the discounted cash flow (DCF) calculation, including revenue assumptions, projected margins, the discount rate and terminal value, and then to create a sensitivity table for growth rates or margins that move 5 percentage points from the base case. Memo drafting with financial data connectors relies on Claude Enterprise capabilities.